**How does a self-hosted Claude Code session send its token to my service? Is there a special handshake?**

No special handshake is involved. A session in a Claude Code self-hosted environment (public beta, Team and Enterprise plans) presents its signed token as an ordinary bearer credential. A script that Claude runs can call your service like this:

```bash
curl -H "Authorization: Bearer $CLAUDE_CODE_SESSION_ACCESS_TOKEN"
```

Your service does the rest. It fetches the verification keys that Anthropic publishes at a public JWKS (JSON Web Key Set) endpoint, checks the signature, and reads the token's claims to decide what access to grant. By default, sessions behind a self-hosted Agent Proxy get a proxy-only token that your service can't verify; registering the runner directly avoids that.